A `configs` entry of an `agent_toolset_20260401` tool, the agent toolset in Claude Managed Agents, must not name `web_fetch` or `web_search` on Amazon Bedrock. If it does, the request to the beta Managed Agents API fails with a 400 error. Setting `enabled: false` on the entry does not avoid the failure, since naming either tool is enough to cause it. Amazon Bedrock does not support these two tools.